**Q: In Java, can I detect a refusal on a streamed Claude message thread turn by checking the stop reason on `thread.lastMessage()`?**

That check will miss it. For message threads (a Claude API beta), four SDKs put the finished response of a streamed turn on the thread helper: `thread.lastMessage()` in Java, `thread.LastMessage` in C#, `thread.LastMessage()` in Go, and `$thread->lastMessage()` in PHP. After a refusal, these accessors keep returning the previous turn's response, and they return nothing if the refused turn was the first one. Your code could then mistake an old answer for the new one. Look for `stop_reason: "refusal"` in the stream's events as you read them.